**Q: I want a weekly report on what we pay for SaaS tools, but I figure an agent starts blank every run and would just list the same prices each Monday. Can Claude Managed Agents remember last week?**

Yes, through a memory store, which the agent reads before starting and writes to when done. Your pricing agent would first check what it found last week and, after finishing, store what changed. The next report can then say "compute costs are 15% lower since last week" instead of repeating static data. Memory helps with incidents as well. An agent can check past incidents, notice that an alert looks like a DNS resolution issue from two weeks ago caused by a misconfigured TTL, and start with that context instead of diagnosing from scratch.